# Worked example: an allowlist for Claude for Outlook on Vertex AI direct

A company deploys the Claude for M365 add-ins, including Outlook, on the Vertex AI direct path with region `eu`. It sets no gateway of its own and lists one remote MCP server as a connector. Because inference goes to Vertex AI, the third-party platform (3P) allowlist applies. The network team builds it in four passes.

**Pass 1: domains that every 3P deployment needs.**

```text
pivot.claude.ai
claude.ai/api/
appsforoffice.microsoft.com
ajax.aspnetcdn.com
login.microsoftonline.com
```

The last entry handles Microsoft Entra ID sign-in through Nested App Auth, reading admin config and issuing tokens. It would be required here even without Outlook, whereas an Anthropic API (1P) deployment needs it only for Outlook's Graph token.

**Pass 2: Vertex AI direct.**

```text
accounts.google.com
oauth2.googleapis.com
aiplatform.googleapis.com
<region>-aiplatform.googleapis.com
aiplatform.us.rep.googleapis.com
aiplatform.eu.rep.googleapis.com
```

The first two cover the Google OAuth consent screen and token exchange and refresh. Next come the global and regional inference endpoints, where `<region>` stands for the GCP region. The final pair are multi-region endpoints, which apply because the region is `us` or `eu`.

**Pass 3: features.** Outlook adds `graph.microsoft.com`, the Microsoft Graph mailbox and calendar API. The connector adds the URL of the server listed in `mcp_servers`. The task pane calls that server directly from each user's machine, so its owner must allow CORS for `https://pivot.claude.ai`, and so must its authorization server if it uses OAuth sign-in.

**Pass 4: the optional entry.** The team decides whether to allow `o1158394.ingest.us.sentry.io`, which receives crash and error reports. Blocking it weakens diagnostics and affects nothing else.